**Q: Curious about the mechanics: does recognizing a returning conversation mean the API keeps a copy of my prompt for sticky routing?**

No copy is kept for it. Sticky routing, in the Claude API's server-side fallback beta, sends later requests of a conversation to the fallback model that answered earlier. It stores two things: a hash of the conversation's start and the model's ID. The content itself isn't stored.

A later request matches when it starts with the same `system`, `tools` and messages and names the same model. Under zero data retention (ZDR), or with customer-managed encryption keys, not even the hash and ID are recorded, so those requests have no sticky routing.